An IT administrator at a hotel chain, Noor, needs to link a new reservations gateway to Claude, but the organization is full. Her list holds a retired test gateway and an address left from an authorization server nobody uses any more.

Claude Tag's **Federated agent access** lets an organization register 5 addresses, and the way to free a slot depends on what occupies it. For the test gateway, Noor clicks **Remove** in its row of the **Gateways** table. The authorization server's address, which also counts toward the 5, takes two steps in order. First she clicks **Remove** in the server's row of the **Authorization servers** table. Then she removes its address from the **Gateways** table. Either removal makes room for the reservations gateway. These changes need an organization Owner or full Claude Tag management permission.